**Q: I'm fairly sure the OpenLens plugin for Claude is read-only and just pulls reports. Can you confirm?**

It is not limited to retrieval. OpenLens, the Claude marketplace plugin that measures how a brand appears in AI-generated answers, lists several tools that add or remove items. Four of them add things: `add_competitors`, `add_prompt_attributes`, `add_prompts`, and `add_topics`. Four delete things: `delete_competitors`, `delete_project`, `delete_prompts`, and `delete_topics`. Prompt attributes are the exception in the naming, since the tool listed for them is `archive_prompt_attributes`, with an archive prefix instead of delete. Competitors, prompts and topics each have both an add tool and a delete tool in the list.